**`data/` recovery from a current backup, in three steps**

The `data/` directory of a Claude Enterprise MCP tunnel on Docker Compose can be recovered from a backup when the whole directory was lost and the backup is current. The steps run in this order:

1. Put `data/` back with the owner and mode that it had.
2. Update the server certificate, since the restored one can be expired.
3. Create both containers again.

An install with no current backup rebuilds the directory through a different procedure.